A garden-planning service runs its agent once a month for each customer. Every run begins knowing nothing about the soil, last season's plantings or the pests already dealt with, so the developer has been rebuilding a history file by hand and attaching it each time.

Claude Managed Agents offers memory stores for this. A memory store is attached to a session as a resource of `type: "memory_store"`, alongside any files or GitHub repositories, and it provides persistent memory across sessions. What is kept there remains available to a later session that attaches the same store.

A session can have at most 8 memory stores. A design with one store per garden bed would break for a customer with twelve beds, while one store per customer stays well inside the cap. Memory stores behave differently in self-hosted sandboxes than in cloud environments.